Vercel can serve the cross-origin isolation headers that enable SharedArrayBuffer, the shared-memory web API, for a Zoom Meeting SDK Web app. The Zoom plugin in Anthropic's knowledge-work-plugins repository shows a Next.js project returning them from `async headers()` in `next.config.js`:

```javascript
module.exports = {
  async headers() {
    return [
      {
        source: '/(.*)',
        headers: [
          {
            key: 'Cross-Origin-Opener-Policy',
            value: 'same-origin',
          },
          {
            key: 'Cross-Origin-Embedder-Policy',
            value: 'require-corp',
          },
        ],
      },
    ];
  },
};
```

Projects not built on Next.js list the same two headers in the `headers` array of `vercel.json`, with source `"/(.*)"`.